A draft brief needs to follow both the theory of the case and the house style, meaning citation format, structure, tone and length norms. In Anthropic's claude-for-legal repository, both are read from `~/.claude/plugins/config/claude-for-legal/litigation-legal/CLAUDE.md`. Loading that file for context is an instruction in the brief-section-drafter skill, which belongs to the litigation-legal plugin.